**Receiving one participant's video from Zoom RTMS**

Getting a particular participant's video takes two extra steps: subscribing to `PARTICIPANT_VIDEO_ON` and `PARTICIPANT_VIDEO_OFF`, and sending a `VIDEO_SUBSCRIPTION_REQ` that carries a live `user_id`. If the app later sends a request for someone else, the earlier participant's stream is replaced. These requirements apply when a Zoom RTMS app uses the individual video mode called `VIDEO_SINGLE_INDIVIDUAL_STREAM`, as the RTMS skill of the partner-built Zoom Plugin for Claude describes.